**Q: My understanding is that with the Zoom Video SDK for Web I have to listen for events to show other people's video, and await the SDK calls. Correct?**

That is right on both counts, according to the Video SDK for Web guide in the partner-built Zoom plugin for Claude. The guide describes the SDK as event-driven: an app listens for events in order to render participant videos. It also says that all SDK operations are async and should be called with `await`. Its example handler for a participant's video shows both points:

```javascript
client.on('peer-video-state-change', async (payload) => {
  if (payload.action === 'Start') {
    const element = await stream.attachVideo(payload.userId, VideoQuality.Video_360P);
    container.appendChild(element);
  } else {
    await stream.detachVideo(payload.userId);
  }
});
```

Here `stream` comes from `client.getMediaStream()` after the session is joined.